Dev owns a bike repair shop and already has a CRM connected. He asks what else could sharpen a picture of how customers feel about his service. The review-reputation skill in Anthropic's Small Business plugin lists two optional sources. A support desk, Zoho Desk, adds tickets by customer, priority and status, which carry complaints in the customer's own words. Gmail adds complaint and praise language found in email threads. Two more sources are always available and need no connector. Web research reads publicly visible reviews on Google, Yelp and Facebook. Pasted or exported reviews come with dates and ratings, and the skill calls them the best source there is. Dev can add Gmail if riders mostly email him, and he can supply his reviews either way.